**Q: Writing an internal summary of workload authorization grants for Claude Managed Agents. Can anyone turn it on, and do session transcripts disappear on their own?**

Neither. These grants, the short-lived JWTs that let an agent get an access token for an MCP server under its own identity, are a beta feature on the Claude API with the beta header `managed-agents-2026-04-01`. To test your server, request access at https://claude.com/form/workload-authorization-grants.

Transcripts stay around: sessions are stateful resources, and their transcripts persist until you delete them. The feature is not eligible for zero data retention (ZDR). The one exception is self-hosted Managed Agents under Legacy ZDR.